Devon leads a support team whose weekly report, produced by a Claude Code plugin command, takes too long. The command fetches each record one at a time from an external service.

For "Performance Issues" with MCP (Model Context Protocol) tools, the plugin-dev toolkit's mcp-integration guide in `anthropics/claude-plugins-official` says to check four things: queries are batched instead of made as individual calls, results are cached when appropriate, no unnecessary tool calls are made, and calls run in parallel when possible.

Devon's one-at-a-time loop fails the first check. The guide's preferred shape is a single query with filters, shown with its example tool name:

```markdown
Steps:
1. Call mcp__plugin_api_server__search with filters:
   - project_id: "123"
   - status: "active"
   - limit: 100
2. Process all results
```

Parallel calls suit tools that don't depend on each other, and cached results are re-fetched only if data changes.